During a heated disagreement in anthropics/claude-code-playground, the Anthropic DevRel team's GitHub repository for Claude Code examples, a hobbyist sees someone post another participant's home address without asking. Is that actually against the rules? It is. The repository's Code of Conduct names "Publishing others' private information, such as a physical or email address, without their explicit permission" as an example of unacceptable behavior. The other examples are sexualized language or imagery and sexual attention or advances of any kind; trolling, insulting or derogatory comments, and personal or political attacks; and public or private harassment. The list ends with a broader item: other conduct that could reasonably be considered inappropriate in a professional setting. Because of that last item, behavior need not match one of the specific examples to be unacceptable.